**Someone told me the Fundraise Up plugin can show donations that came in through AI assistants. Is that right?**

It is, according to Fundraise Up's listing for Fundraise Up for Organizations in the Claude marketplace. The company says users can "follow donations made or referred by AI assistants," a phrase that covers two cases: gifts an assistant made and gifts an assistant referred. The same sentence of the listing makes a second AI-related claim, that the plugin can measure the contribution of Fundraise Up's own AI features. Both sit alongside the more general ability to explore fundraising results from the chat.